**Calling Get Workspace on the Claude API with curl**

Get Workspace, the beta Claude API endpoint that retrieves one Workspace, is called directly at `api.anthropic.com` with this curl command:

```bash
curl https://api.anthropic.com/v1/organizations/workspaces/$WORKSPACE_ID \
    -H 'anthropic-version: 2026-10-21' \
    -H "Authorization: Bearer $ANTHROPIC_API_KEY"
```

`$WORKSPACE_ID` holds the ID of the Workspace. The API key, stored here in `$ANTHROPIC_API_KEY`, is passed as a Bearer token in the `Authorization` header, and the command sets `anthropic-version` to `2026-10-21`.